Vapi MCP is a connector listed in the Claude marketplace for building, testing and managing Vapi voice AI agents from Claude. Vapi is the platform on which those agents run, making and answering phone calls. The connector lets Claude work in the user's Vapi account. As a result, the user can build and run voice agents by describing what they want.